Editing a thinking block, damaging or omitting its signature, placing it in a `user` message, attaching `cache_control` to it, or ending a request on one all cause the Claude API to reject the request. So do three configuration mistakes: requesting adaptive thinking from a model without it, pairing adaptive thinking with a token budget, and sending an unaccepted `display` value. Each of these failures comes back with status 400 and the error type `invalid_request_error`.